**Q: Zoom WebSocket close handler: which codes get which treatment?**

The error-handling example in the WebSocket connection reference of the Zoom plugin (partner-built, in Anthropic's knowledge-work-plugins repository) uses a `switch` with four branches. Code 1000 is only logged. Codes 1001 and 1006 schedule a reconnect. Code 1008 is treated as an auth error, so the token is refreshed before reconnecting. Every other code, including 1011, falls to the default branch, which logs an unexpected close and schedules a reconnect.

```javascript
ws.on('close', (code, reason) => {
  switch (code) {
    case 1000:
      console.log('Connection closed normally');
      break;
    case 1001:
    case 1006:
      console.log('Connection lost, reconnecting...');
      scheduleReconnect();
      break;
    case 1008:
      console.log('Auth error - refreshing token');
      refreshTokenAndReconnect();
      break;
    default:
      console.log(`Unexpected close: ${code} - ${reason}`);
      scheduleReconnect();
  }
});
```